An increase in recall accuracy of up to 15% is the figure Anthropic reported from its own internal evaluations of Claude's built-in citation capabilities, which it said outperformed most custom implementations. The number is an upper bound, and the claim covers most rather than all custom approaches. It appeared in the June 23, 2025 announcement of Citations, an API feature then offered for Claude 3.5 Haiku and the new Claude 3.5 Sonnet.